**Would flipping `order` or restarting from page one get me past the Compliance API's "too many large session transcripts" 429?**

Changing the request isn't the fix. The error, identified by `transcript_read_server_busy` in `error.details.error_code`, might occur with either `order` value. It comes from a single endpoint, the one that returns messages for local sessions (those that run on users' machines), for a page of a very large session:

```text
GET /v1/compliance/apps/sessions/local/{session_id}/messages
```

Wait the number of seconds in the `retry-after` header, then send the identical request. Keep the same `page` value, or send none if the original had none. When the retry returns the same error, wait and resend in the same way again.